Pull-request descriptions at one startup come from an internal bot written in Go. Its author wants to watch each Claude request go by in the terminal during development, without writing logging code around every call.

That is a job for OpenTelemetry tracing in the Anthropic Go SDK, which can emit a span (a record of one operation) per request. Fetch the latest SDK, noting the `/v2` in the module path:

```bash
go get github.com/anthropics/anthropic-sdk-go/v2@latest
```

The bot doesn't use the OpenTelemetry SDK yet, so it also needs that SDK and a console exporter, `stdouttrace`, which prints spans:

```bash
go get go.opentelemetry.io/otel/sdk go.opentelemetry.io/otel/exporters/stdout/stdouttrace
```

Go programs that already use the OpenTelemetry SDK leave out the second command. Once the modules are in place, the author registers a tracer provider, the OpenTelemetry object that creates spans and hands them to the exporter, before the first traced call.